Someone who wants to examine their own Claude history, either to see where their Claude Code and Cowork spend goes or to learn which tasks they do with AI, can find two skills for this in a single plugin. The skills are token-doctor, for spend, and task-profile, for tasks. They come together as AI Adoption, whose Claude marketplace listing is at claude.com/marketplace/plugins/ai-adoption.